Finding a dataset, dashboard or pipeline is one task, and understanding it is another. An AI agent can do the first by searching across those assets, and the second by retrieving their ownership, the governance policies, the quality signals and the documentation. This search-then-pull sequence is offered by DataHub's MCP server, according to the DataHub plugin's listing in the Claude marketplace.